**Will Claude's citations point to charts and pictures in my PDF?**

*My reports are full of figures. PDFs are supported for citations, so I assume an answer can cite a chart image on page 4?*

It can't. The citations feature of the Claude API lets Claude cite text but not images, and that limit applies inside PDFs as well. For a PDF with citations enabled, the API extracts the text and chunks it into sentences, and that extracted text is what citations refer to, reported as a page number range. The chart image on page 4 is not citable. Text that the API extracts from the report, such as a paragraph discussing the chart, can be cited.